**Seven names for the WIF identity token option**

`option.WithFederationTokenProvider()`, `IdentityTokenConfig` and `.identity_token()` look unrelated, but in the Anthropic SDKs they serve one role: receiving the Okta token for Workload Identity Federation (WIF) to the Claude API. The full mapping from name to language is:

| Option | SDK language |
|---|---|
| `identity_token_provider` | Python |
| `identityTokenProvider` | TypeScript |
| `identityProvider` | PHP |
| `IdentityTokenProvider` | C# |
| `option.WithFederationTokenProvider()` | Go |
| `IdentityTokenConfig` | Java |
| `.identity_token()` | Rust |

The TypeScript and C# names differ only in the case of the first letter, and the PHP name omits the word `Token`.